A property-management platform has a home-built identity server. Its metadata page is visible only inside the company network, but its public signing keys are posted at an address anyone can reach. The team is considering a proxy to expose the metadata so that its tenant-message assistant can call the Claude API.

Workload Identity Federation handles this case with the `explicit_url` JWKS mode. JWKS is the set of public keys that verify the issuer's JWT signatures. Register the issuer with this `jwks` value, pointing at the public key address:

```json
{ "type": "explicit_url", "url": "https://..." }
```

Anthropic fetches the JWKS straight from `url`. It never connects to `issuer_url`, using it only for a string comparison with the JWT's `iss` claim. Choose this mode when discovery is internal-only but the JWKS is publicly reachable, or when the identity provider serves no discovery document at all.